**Decision guide: getting Zoom video to your users**

The `zoom-general` skill of the partner-built Zoom plugin (repository anthropics/knowledge-work-plugins) indexes use-case guides by task. These questions lead to the ones about links, embedding, and custom interfaces.

**1. Do you need to embed at all?** Read "Meeting Links vs Embedding" (`use-cases/meeting-links-vs-embedding.md`). It helps you choose between distributing the meeting's `join_url` and embedding the meeting with an SDK.

**2. If you embed, where does the app run?**
- For an app in general, start with "Embed Meetings".
- For a browser-based web app, use "Web SDK Embedding".
- For an Electron desktop application, use "Electron Meeting Embed".
- For React Native, use "React Native Meeting Embed", which embeds the Meeting SDK.

**3. Do you want your own interface?** When the interface surrounds a real Zoom meeting on the web, "Custom Meeting UI (Web)" uses the Meeting SDK's Component View. When you want a custom session experience, "Custom Video" helps you decide between the Video SDK and related components. When speed of delivery matters for a Video SDK-based interface, "Prebuilt Video UI" uses the UI Toolkit.

**4. Are you shipping natively on several platforms?** Two guides standardize delivery with shared auth and version controls, and their platform lists differ in one place. "Native Meeting SDK Multi-Platform Delivery" covers Android, iOS, macOS, and Unreal. "Native Video SDK Multi-Platform Delivery" covers Android, iOS, macOS, and Unity.

**5. Is it a mobile video session in Flutter or React Native?** "Flutter Video Sessions" builds Video SDK sessions in Flutter mobile apps, and "React Native Video Sessions" builds custom video sessions in React Native.